Hugo's feature branch has fallen far behind, and he wants Claude to replay his commits on top of the latest code. He even granted the git command explicitly, and still the request was turned down.

What he added to his Claude Code GitHub Action (anthropics/claude-code-action) setup was this:

```
--allowedTools "Bash(git rebase:*)"
```

Granting the tool isn't enough, because the no-rebase restriction is enforced in the system prompt, the standing instructions that the action gives Claude. It applies even when the underlying git tools are allowed. According to the action's FAQ, Claude in that case still declines the rebase and explains the limitation rather than running the command.

Hugo has two ways forward. He can rebase locally himself, or use the Claude Code CLI outside the action. Either way he then pushes the result.